Tomasz maintains his team's build tooling. He wrote a script that cleans keys out of shell commands before Claude Code runs them, and the cleaning works, but everything else the tool call carried disappears. His script sends back an object containing only the new command.

The cause is how rewriting works in a Claude Code PreToolUse hook, the hook that fires before a tool call. A hook rewrites a call by returning `updatedInput`, and `updatedInput` replaces the entire input object. Any field not echoed back is lost.

The fix is to start from the original input and change one field. In a `jq` hook on the Bash tool, the line looks like this:

```
updatedInput: (.tool_input | .command |= gsub("sk_live_\\w+"; "REDACTED"))
```

This takes the whole `.tool_input`, swaps any `sk_live_` key in `.command` for `REDACTED`, and passes every other field through unchanged.